Three Claude Code settings, `language`, `outputStyle`, and `maxProseWidth`, shape Claude's responses. `language` has Claude respond in a language other than English. `outputStyle` applies an output style, which changes Claude's role, tone, and output format. `maxProseWidth` caps how wide the prose in Claude's responses runs in a wide terminal. Each one can go in any settings file: `~/.claude/settings.json`, `.claude/settings.json`, `.claude/settings.local.json`, or managed settings deployed by an organization.